**Q: As I understand it, Claude Desktop only looks for managed configuration changes every half hour. We run a 3P deployment. Is that fixed, or can I shorten it?**

The 30-minute figure is out of date. Claude Desktop v1.46388.1 (2026-09-04) added `configRecheckIntervalMinutes` for third-party (3P) deployments. It sets how often a running app re-checks its managed configuration for changes, and it accepts 2 to 30 minutes. When the key is unset, the interval is 10 minutes; before that release the app checked every 30.

A served value for this key applies without a restart, and you can also set the key from device management.